A site reliability engineer at a logistics company spends many nights piecing together what went wrong during outages. She wants to try building an AI helper that investigates incidents, and she learns best by typing the code herself instead of watching slides. Her schedule also rules out attending anything at a fixed time.

Anthropic's webinar "How to ship and scale agents with Claude Managed Agents" fits both constraints. It is available on demand, so she can start it when a quiet evening comes. It is also a hands-on workshop: participants build an agent live on their own laptop. The project is a working incident-investigator agent, which participants build and ship on Anthropic's Managed Agents platform. The featured speakers are Isabella He of Applied AI at Anthropic and Eric Liu, Product Manager at Notion.